The assertion callback of the `oauth_exchange` supplier is an HTTP endpoint that you build so that a self-hosted Claude Managed Agents server can get short-lived model gateway tokens. The server calls it with a `POST` request and a JSON body like this:

```json
{
  "version": 1,
  "purpose": "inference",
  "session": {
    "id": "sesn_011CZkZAtmR3yMPDzynEDxu7",
    "agent_id": "agent_011CYm1BLqPXpQRk5khsSXrs",
    "environment_id": "env_01595EKxaaTTGwwY3kyXdtbs"
  },
  "principal": {
    "issuer": "https://login.example.com/oauth2/default",
    "subject": "00u1a2b3c4d5e6f7g8h9"
  },
  "request_id": "req_011CSHoEeqs5C35K2UUqR7Fy"
}
```

`session` identifies the session, its agent, and its environment, while `principal` is the caller that created the session. Write the callback to ignore any fields that it doesn't know.